**What should a Text to SQL test suite for Claude cover?**

*I lead a data team and am drafting acceptance tests for a Claude-based query assistant. Is there a reference list of what to measure?*

The Claude Cookbook guide "Text to SQL with Claude" (September 23, 2024) has one. Its evaluation, built with the open source toolkit Promptfoo, covers five dimensions:

1. **Model type:** both a Haiku model and a Sonnet model are evaluated.
2. **Syntax:** the SQL must be valid and execute without errors.
3. **Query semantics:** the SQL must capture the question's intent through correct tables, proper joins, and appropriate aggregations and groupings.
4. **Result correctness:** the SQL is executed against a test database, and the results are compared with expected outcomes.
5. **Complex queries:** the tests grow harder, adding multi-table joins, subqueries, window functions and complex aggregations.